**Q: What is Claude Code actually for? I assumed it was just something that spits out snippets when you ask.**

Its scope is wider than snippets. Claude Code is Anthropic's product for building software with Claude, and it covers four kinds of work: planning, writing, debugging, and shipping. Writing the code is only one item on that list. A developer can also use Claude Code to plan a change before it is written, to debug it when something breaks, and to ship it when it is ready. Anthropic positions Claude Code for use wherever a developer codes.